**In a Claude Code Interrupt hook, how do I tell Esc during a response from Esc at a permission prompt?**

Read the `reason` field. The `Interrupt` event (Claude Code v2.1.335 or later) runs when an interrupt ends Claude's turn in the main conversation, and `reason` takes one of four values:

- `stop`: `Esc`, `Ctrl+C`, or a stop request came in while Claude was working.
- `permission_denied`: a denial ended the turn, which includes pressing `Esc` at a permission prompt.
- `rewind`: you rewound to an earlier message, or edited your prompt after Claude declined it.
- `other`: anything else stopped the turn.

Your two cases therefore show up as `stop` and `permission_denied`. The matcher filters on `source`, so check `reason` inside your script.